The computer use toolset was the recommended destination for computer use on Claude Fable 5.2 and Claude Mythos 5.2 in the November 9, 2026 release notes. The earlier tool was this one:

```
computer_20251124
```

With these two models it returned a 400 error on every platform except Amazon Bedrock. The change was listed among those that could break code coming from Claude Fable 5.1.